**Where `2026-10-21` goes in an RBAC Group rename request**

The value `2026-10-21` appears as a header value in Anthropic's example request for renaming an RBAC Group with the Claude API, a call open to Claude Enterprise organizations only:

```bash
curl https://api.anthropic.com/v1/organizations/rbac_groups/$RBAC_GROUP_ID \
    -H 'Content-Type: application/json' \
    -H 'anthropic-version: 2026-10-21' \
    -H "Authorization: Bearer $ANTHROPIC_API_KEY" \
    -d '{"name": "Engineering"}'
```

The header that carries it is `anthropic-version`. The Update RBAC Group endpoint defines this header as a string and treats it as optional.